Claude Haiku 4.5 has a dated model ID whose spelling depends on the platform:

- Claude API: `claude-haiku-4-5-20251001`
- Claude Models on Google Cloud (Google managed): `claude-haiku-4-5@20251001`
- Amazon Bedrock (`bedrock-runtime`): `anthropic.claude-haiku-4-5-20251001-v1:0`

All three carry the snapshot date `20251001`. The Bedrock form needs one more step before use: calling the model requires an inference profile prefix, such as `global.` or `us.`, at the front of the ID.